Pub-quiz questions need checking, and the developer of a trivia-night app has been doing it by searching manually, then pasting page text into prompts. She wants an agent to do the lookups itself, and she has opinions about which sites it should trust.

Claude Managed Agents (beta) ships web search and fetch as built-in tools: search finds pages on the web, and fetch retrieves content from URLs. She does not have to write either.

Domain limits are optional and come in two forms. An allowlist restricts the tools to the domains she names, which suits a geography round checked only against a few reference sites. A blocklist shuts out the domains she names, which suits general rounds where she only wants rival quiz sites kept away. She can also leave both unset.